A team lead fixed one particular Opus model for his group's sessions. One day a message is flagged, the session switches models, and the model it moves to is not the one he chose. He asks whether his configuration was lost.

The explanation is a change in Claude Code 2.1.284 to safety-related model switches. It concerns sessions that pin an Opus model, meaning they fix it with the `ANTHROPIC_DEFAULT_OPUS_MODEL` environment variable or with `modelOverrides`. On the Anthropic API, the API now picks the model to switch to for each kind of flag. The pinned model no longer determines the target of such a switch.

The change is stated for the Anthropic API, which his team uses, so different kinds of flags can lead to different models.